**Delivery Hero: How a Group of Local Brands Centralized Its Engineering**

Delivery Hero, the subject of a Claude customer case study, was founded in 2011. It operates in about 65 countries, where local brands connect customers with restaurants, grocery stores and shops, and the group processes over 11 million orders daily. The case study lists it as a large software-industry customer in the EMEA region that uses the Claude Platform, with Google as partner.

The company's structure shaped its engineering. Many of the local brands had been independent startups before they were acquired, and for years each ran with near-total autonomy over technical decisions. When Delivery Hero began centralizing around 2021, it found that every team had a different build system, a different infrastructure setup and deeply held preferences about both. Rodrigue Schäfer, Vice President of Platform, described the effort this way: "Convincing everybody that a global developer platform might be a good idea took around a year and a half."

Access to AI models was centralized in a way that left tool choice open. Delivery Hero used Google Cloud, which hosts Claude and other AI models as a managed service, and placed a proxy called LiteLLM in front of it. The proxy routes engineers' requests to the models, so an engineer can use any of the Google Cloud models from whichever coding tool that engineer prefers. Schäfer said the combination lets the company move forward with the newest models. "Otherwise, we might need to wait several months," he said.